# Reference card: Claude models with date-stamped IDs on Amazon Bedrock

Four Claude models on the `bedrock-runtime` endpoint have a base model ID that includes a date and ends in `-v1:0`. They look alike, but they differ in status and in the routing prefixes that can go in front of the ID to form an inference profile ID.

| Model | Base model ID | Marked deprecated | `jp` | `au` |
| :--- | :--- | :--- | :--- | :--- |
| Claude Haiku 4.5 | `anthropic.claude-haiku-4-5-20251001-v1:0` | No | Yes | Yes |
| Claude Sonnet 4.5 | `anthropic.claude-sonnet-4-5-20250929-v1:0` | Yes | Yes | Yes |
| Claude Opus 4.5 | `anthropic.claude-opus-4-5-20251101-v1:0` | Yes | No | No |
| Claude Opus 4.1 | `anthropic.claude-opus-4-1-20250805-v1:0` | Yes | No | No |

**A date in the ID doesn't signal deprecation.** Claude Haiku 4.5 has one and isn't marked deprecated in Anthropic's table.

**Retirement dates come from AWS.** The partner sets lifecycle dates on a partner-operated platform such as Bedrock, and they can differ from the Claude API schedule. Amazon Bedrock's model lifecycle page gives the current retirement date for each model.

**Successors must be checked for prefix support.** An application calling `jp.anthropic.claude-sonnet-4-5-20250929-v1:0` can keep `jp` only with a model listed for it. Those are Claude Sonnet 5.5, Sonnet 4.6, Opus 5.5, Opus 4.8, Opus 4.7, Haiku 5.5 and Haiku 4.5, which, like Sonnet 4.5, take all five prefixes (`global`, `us`, `eu`, `jp`, `au`). An application on `au` has three further choices: Claude Sonnet 5, Claude Opus 5 and Claude Opus 4.6, none of which is listed for `jp`.